The social-content-engine skill in Anthropic's small-business plugin tells Claude never to fill an image slot with a repeated photo without asking the owner. The rule applies to designs that show several products, such as grids and carousels. The skill explains it this way: "Three identical tiles in a 'three products' grid reads as a mistake, because it is one."